**`connectorRequests.approve` and `connectorRequests.deny` in the Anthropic TypeScript SDK**

`approve` and `deny` are the beta methods on `client.beta.organization.connectorRequests` that decide a connector request. `approve(directoryConnectorID, { ...params })` sends POST /v1/organizations/connector_requests/{directory_connector_id}/approve. `deny(directoryConnectorID, { ...params })` sends POST /v1/organizations/connector_requests/{directory_connector_id}/deny. Each takes the directory connector ID, which identifies the request, and each returns a `BetaConnectorRequest`.

```ts
// Both -> BetaConnectorRequest
await client.beta.organization.connectorRequests.approve(directoryConnectorID, { ...params });
await client.beta.organization.connectorRequests.deny(directoryConnectorID, { ...params });
```